Claude Tag, the foundation of Anthropic's data analytics agent in Slack, can be connected to business context beyond the data warehouse. Anthropic's data team said in August 2026 that for an organization with a knowledge graph, internal search, or even just well-organized incident and changelog feeds, connecting Claude Tag to them is the highest-leverage information to add after the warehouse itself. Claude Tag can also be connected so that it reads and gets context from key channels across Slack.